**Who can use a Skill after it's uploaded via the Skills API? And does that carry over to Claude Models on Google Cloud?**

Distribution through the Skills API is workspace-scoped. An Agent Skill uploaded that way is available to all members of the workspace, not only to the person who uploaded it.

Don't carry that rule over to Claude Models on Google Cloud (Anthropic managed). Skill sharing works differently there, so check the sharing scope described in the Agent Skills overview before you plan a rollout on that platform.

Workspace scope also stops at the API. A custom Skill uploaded through the Skills API is not available on claude.ai or in Claude Code, and each of those surfaces needs a separate upload.